**Quick check before we accept the EFS terms on Claude Platform: does acceptance switch it on for every organization?**

No. Accepting the terms on Claude Platform gives Enterprise Frontier Safeguards (EFS), which is in beta, only to organizations that don't process protected health information (PHI). Any organization that has HIPAA readiness turned on is shut out of EFS as well. A Business Associate Agreement (BAA) with Anthropic offers no way around the PHI rule, since the restriction stands with or without one. Moving to a cloud provider won't help a BAA holder either: with a BAA, EFS is not currently available on Amazon Bedrock, nor on Claude Models on Google Cloud (Google managed).